Which model should be credited once a Claude API stream ends, if a refusal may have moved the request to another model? Take the first candidate from the opening event, then replace it whenever a handover block begins. In the Python SDK, with `stream` returned by `client.beta.messages.create`:

```python
model = None
for event in stream:
    if event.type == "message_start":
        model = event.message.model
    elif event.type == "content_block_start":
        if event.content_block.type == "fallback":
            model = event.content_block.to.model
```

The handover block is the `fallback` content block of server-side fallback, a beta under `server-side-fallback-2026-07-01`. If the stop reason is `refusal`, no model answered.